**`userPrincipalName` in employee-ID format and Claude SCIM**

`userPrincipalName` is the Microsoft Entra ID attribute used by the default SCIM `userName` mapping, and it may hold an employee-ID-format value instead of a real email. When it does, switch Claude's SCIM provisioning to the `mail` attribute. Changing one side alone is a common mistake: the SCIM mapping (Enterprise applications → Provisioning) and the SSO email claim (Single sign-on → Attributes & Claims, or App registrations → Token configuration) must both be updated. This concerns Enterprise plans and Console organizations using SCIM.